A resolved promise doesn't prove that Claude changed the display mode of an MCP App view (a rendered instance of the app's UI). Whether Claude grants or refuses, the promise resolves with the mode that Claude set. The way to learn the outcome is to check whether the returned `mode` equals the requested mode. The call that behaves this way is `app.requestDisplayMode` in the MCP Apps SDK, and the request it sends is `ui/request-display-mode`. In this TypeScript, `app` is the view's connected `App` instance, and the lines run inside a click handler:

```ts
const requested = "fullscreen";
const { mode } = await app.requestDisplayMode({ mode: requested });
if (mode !== requested) console.log(`Refused, still ${mode}`);
```